**Q: I'd like to try Anthropic's "Ship Your First Managed Agent" workshop, but I'm a slow coder. How much of it would I have to write myself?**

None of it by hand. The workshop lives in the `ship-your-first-managed-agent` directory of Anthropic's GitHub repository anthropics/cwc-workshops, and it teaches Claude Managed Agents by having a coding agent write all the code (the workshop's README names Claude Code). The work comes in four parts. For each one you paste a single prompt, and afterwards you talk to the agent that was just built. The directory's `AGENTS.md` file holds the notes for the coding agent, and it states the division of labour to that agent this way: "You write everything; they paste one prompt per part and then talk to the agent you built."